**We closed a case a while back using the claude-for-legal litigation plugin, and now the other side has appealed. How do I get the old matter back to active?**

You don't reactivate it through this skill. The matter-close skill in the litigation-legal plugin of Anthropic's claude-for-legal repository does not re-open closed matters. When a closed matter comes back, whether as an appeal like yours or as related litigation, the skill says to open a new matter instead. The new matter should reference the closed one in `matter.md`, the per-matter file that holds intake context. Since closed matters are never deleted by the skill and remain both in `_log.yaml` (the matter log) and on disk, the earlier record is still there for the new matter to point to.